Removing web search from `tools` while its call is still waiting behind client tool calls makes the Claude Messages API reject the follow-up with a message containing ``but no `web_search` tool was provided``. The tool name varies by server tool. Skipping the result for a client call, or placing text or anything else ahead of the results, yields `` `tool_use` ids were found without `tool_result` blocks immediately after ``. All three mistakes return HTTP 400 with the type `invalid_request_error`.